**Troubleshooting: a skill's events are missing from the Compliance API feed**

*Symptom.* A query to `GET /v1/compliance/activities` filters on skill activity types, and one skill shows no creation, replacement or scan records.

*Background.* Six activity types cover skills: `claude_skill_created`, `claude_skill_deleted`, `claude_skill_enabled`, `claude_skill_disabled`, `claude_skill_replaced` and `claude_skill_security_scan_completed`. Each of them can carry `skill_id` and `skill_name`.

*First check: does the skill work as a plugin?* For such a skill, the feed records a `claude_plugin_*` activity instead of the `claude_skill_*` one, so a filter on skill types misses it. Add the plugin counterparts to `activity_types[]`:

| Skill activity | Recorded instead for a skill that works as a plugin |
|---|---|
| `claude_skill_created` | `claude_plugin_created` |
| `claude_skill_deleted` | `claude_plugin_deleted` |
| `claude_skill_enabled` | `claude_plugin_enabled` |
| `claude_skill_disabled` | `claude_plugin_disabled` |
| `claude_skill_security_scan_completed` | `claude_plugin_security_scan_completed` |
| `claude_skill_replaced` | `claude_plugin_version_created` |

The last row breaks the pattern. Code that builds plugin type names by swapping `skill` for `plugin` gets five of the six right and produces the wrong name for replacement. `claude_skill_replaced` records that a skill was replaced, with `skill_version` showing the version after the replacement, and its plugin equivalent is `claude_plugin_version_created`.

*Second check: does your code drop records with no identifier?* Both `skill_id` and `skill_name` are optional and nullable on all six skill types. A join that requires either field discards any record without it.

*Third check: does your parser accept every scan verdict?* A `claude_skill_security_scan_completed` record always has a `scan_id` string and a `verdict`. The verdict is one of `"pass"`, `"warn"`, `"fail"`, `"unknown"` or `"unspecified"`, so a parser that allows only pass and fail rejects valid records.